**Q: I thought the whole point of auto mode was not having to approve things. So why is Claude Code asking me, with this message?**

```text
Auto mode can't check actions in this session, so this one needs your approval
```

Auto mode relies on a classifier to check actions before they run, and your session has lost both ways of getting that check. The server-side checks aren't reaching the session, and the API has stopped accepting the classifier requests Claude Code would send as a fallback.

In that state, you approve most actions auto mode would check, or they're denied. The message above is what a terminal shows. On v2.1.337 or later, the VS Code panel and the Desktop Code tab ask for approval too.